**Print delegation live in Python?**

*Claude Managed Agents beta. Want spawn, handoff and report lines, plus the final answer.*

Open the session's event stream and match on `ev.type`. Here `session` is the orchestrator's session, which has already received your question.

```python
import anthropic

client = anthropic.Anthropic()
BETAS = ["managed-agents-2026-04-01"]

def text_of(content):
    return "".join(b.text for b in content or [] if b.type == "text")

final_answer = ""
with client.beta.sessions.events.stream(session.id, betas=BETAS) as stream:
    for ev in stream:
        match ev.type:
            case "agent.message":
                if text := text_of(ev.content).strip():
                    final_answer = text
            case "session.thread_created":
                print(f"[spawn] {ev.agent_name} ({ev.session_thread_id})")
            case "agent.thread_message_sent":
                print(f"[delegate -> {ev.to_agent_name}] {text_of(ev.content)}")
            case "agent.thread_message_received":
                print(f"[report <- {ev.from_agent_name}] {text_of(ev.content)}")
            case "session.status_idle":
                break
print(final_answer)
```

Each event names its worker differently: `agent_name` and `session_thread_id` on a spawn, `to_agent_name` on a handoff, and `from_agent_name` on a report. Overwriting `final_answer` on each non-empty `agent.message` keeps the latest text, and `session.status_idle` ends the loop.